Saving a Claude Managed Agents output file to local disk from TypeScript involves three moves: request the file, turn the response into a `Buffer`, and write it out. The conversion is `Buffer.from(await resp.arrayBuffer())` and the write is `fs.writeFileSync`. The request that produces `resp` is the beta method `client.beta.files.download`, which takes the ID of a listed file.

```typescript
import fs from "fs";

const outDir = `session_files/${session.id}`;
fs.mkdirSync(outDir, { recursive: true });

// f is a downloadable entry from client.beta.files.list
const resp = await client.beta.files.download(f.id);
fs.writeFileSync(`${outDir}/${f.id}`, Buffer.from(await resp.arrayBuffer()));
```